**Brand-new Enterprise Admin API key from claude.ai, and one call fails with 403. Did I copy the secret wrong?**

Read the error message before you blame the copy and paste. Each Enterprise Admin API key reaches only what its scopes allow, and a call to an endpoint that needs a scope the key doesn't hold fails with `403 Forbidden`. In that case the message names the scopes that the endpoint accepts, so compare them with the scopes you selected.

If one is missing, you can't patch the key, because a scope can't be added to an Enterprise Admin API key after it's created. Write down every scope your program needs, create a new key with all of them, switch the program over, check that its calls succeed, and delete the old key.